**Claude Fable 5.2: full platform list?**

*Filling in a deployment matrix. Where is it offered?*

Claude Fable 5.2 is available in six places:

1. The Claude API
2. Amazon Bedrock, through `bedrock-runtime`
3. Claude Platform on AWS
4. Claude Models on Google Cloud (Anthropic managed)
5. Claude Models on Google Cloud (Google managed)
6. Microsoft Foundry

Give AWS and Google Cloud two rows each in your matrix. Amazon Bedrock and Claude Platform on AWS are separate offerings, and Google Cloud has both an Anthropic managed and a Google managed option. In the Bedrock row, record that `bedrock-runtime` is the only endpoint serving Claude Fable 5.2.